`.github/workflows/claude-security-scheduled.yml` is the sample scheduled-scan workflow of the Claude Security plugin for Claude Code, saved as a second file beside the pull request workflow. Its example cron runs Mondays at 04:23 UTC on the default branch, and `workflow_dispatch` allows a manual run on a branch you choose. The job's name must differ from the pull request job's, and only GitHub-hosted Linux runners work.

```yaml
on:
  schedule:
    - cron: "23 4 * * 1"
  workflow_dispatch:

permissions:
  contents: read

jobs:
  claude-security-scheduled:
    runs-on: ubuntu-24.04
    timeout-minutes: 360
```